The `run_agent` loop in the Claude Cookbook's async multi-agent orchestration recipe (Python) decides what to do from each response's `stop_reason`. On `end_turn` it marks the agent "done" and returns its text. On `tool_use` it continues. Any other value raises a RuntimeError:

```python
if resp.stop_reason == "end_turn":
    hub.status[name] = "done"
    return "".join(getattr(b, "text", "") for b in resp.content)
if resp.stop_reason != "tool_use":
    raise RuntimeError(f"unexpected stop_reason: {resp.stop_reason}")
```

Any exception marks the agent "crashed" and is re-raised. After `max_turns` turns (default 20), the agent is marked "done" and a "hit max_turns" notice is returned.